**What the policy-monitor sweep can see**

The sweep mode of `policy-monitor` (`ai-governance-legal` plugin, anthropics/claude-for-legal) reads only structured outputs saved to the configured folder. It does not read email, Slack or informal decisions. The skill also does not enforce that outputs are saved, so AI Impact Assessments (AIAs) and use case triage results kept outside that folder won't be found. Direct query mode, where the user describes a proposed AI practice, works without saved outputs.